**Annual review schedule in a Claude-drafted AI usage policy**

The annual review schedule is part of the nonprofit AI usage policy that Claude drafts in Claude Academy's "Generate an AI policy" use case. It sets a once-a-year review of the policy, which governs how the organization's staff use AI tools. The schedule is already in the draft, but it is not meant to be the only occasion for changes: the AI landscape moves rapidly, so the nonprofit is advised to add triggers for interim updates alongside it.